**Q: A support macro asks customers to paste their file ID into our chat so the bot can load the document through Claude. Any harm in that?**

Yes, it's a security hole, and the macro should go. With the Claude Files API, a `file_id` must never come from an end user or any other untrusted source.

Files aren't tied to the user who provided them. Your bot's API key can access every file in its workspace, so a customer who pastes an ID belonging to someone else's upload would get to read that other person's content. Identify the customer instead, and let your server look up that customer's files in a user-to-file mapping that your application maintains. The IDs then remain server-side references.